After turning on merging of admin sources with `managedSourcesBehavior: "merge"` in Claude Code v2.1.242 or later, an administrator may want to verify on a particular machine which of the organization's managed sources were actually combined. The answer appears on the line labeled `Setting sources`, which is part of the output of the `/status` command run in Claude Code on that machine.

```
/status
```